**Q: Is it true that translated transcription in a Windows Zoom Meeting SDK app depends on a meeting setting, and not only on my code?**

That's right. The Windows Meeting SDK captions guide in the Zoom plugin lists this first among its common pitfalls: multi-language transcription must be enabled in the meeting settings for translation to work. Choosing a target language with `SetTranslationLanguage()` is therefore not enough unless that setting is on. The guide's feature check reports the state through `IsMultiLanguageTranscriptionEnabled()`, called here on `g_captionController`, the meeting's `IClosedCaptionController*`:

```cpp
std::cout << "Multi-language transcription: " 
          << g_captionController->IsMultiLanguageTranscriptionEnabled() << std::endl;
```